# Two error strings side by side: tool continuations in the Claude API

In a mixed turn, Claude calls a server tool (run by the API, such as `web_fetch`) and a client tool (run by your code) together. The API defers the server tool and waits for a user message with your `tool_result` blocks. A badly built message produces one of two errors, and the wording tells you which mistake to look for.

**Client tool error**

```text
`tool_use` ids were found without `tool_result` blocks immediately after: toolu_01PjgRJLbXrXEMZwDNYLnBqk. Each `tool_use` block must have a corresponding `tool_result` block in the next message.
```

**Unresolved server tool error** (400 `invalid_request_error`)

```text
`web_fetch` tool use with id `srvtoolu_01HxbWnMRmbWyMfUtJKC45rA` was found without a corresponding `web_fetch_tool_result` block
```

| What the follow-up message did | Error |
|---|---|
| Put content ahead of the results | Client tool error |
| Answered some `tool_use` IDs but skipped others | Client tool error |
| Held no `tool_result` blocks | Client tool error |
| Added a block, such as text, behind the results | Unresolved server tool error |

The client tool error is raised earlier, so a message with a missing result fails on it first.

The second error can be misleading, since it names a result block that you never write yourself. The cause is the trailing block. The API takes anything after the results as a sign that the assistant turn is over. For a server tool that Claude called directly, the fetch was still waiting, so the closed turn holds a call with no answer.

One rule prevents both failures: the message contains one `tool_result` for each `tool_use` block in the response, and no other blocks. If you have more to tell Claude, let the turn complete and then send that input as a separate user message.